**How do I get rid of the failed extra `tunnel-client` container from a connect token switch, and can I do it from a fresh terminal? This is a Claude Enterprise MCP tunnel on Docker Compose.**

Stay in the shell where you ran the switch. That shell holds `$NEW`, the container ID of the second tunnel client, which was set when you scaled up:

```bash
OLD=$(docker compose ps -aq tunnel-client)
docker compose up -d --no-deps --no-recreate --scale tunnel-client=2 tunnel-client
NEW=$(docker compose ps -aq tunnel-client | grep -v "$OLD")
```

Read the cause of the failure first, and then remove the container:

```bash
docker logs "$NEW"
docker rm -f "$NEW"
```

The old tunnel client keeps serving in the meantime, but it reads the stored token in `data/connect-token` if it restarts.